# Questions to Ask Before Updating a Claude Tag Bundle's Plugins

In Anthropic's beta organization API for Claude Tag, a Bundle holds Plugins, and the Update Bundle Plugins endpoint replaces the Plugins it holds:

```
POST /v1/organizations/claude_tag/bundles/{bundle_id}/plugins
```

Three questions help predict what such a request will do.

**Is the Bundle managed in claude.ai?**
Some Bundles are. If the Bundle named by `{bundle_id}` is one of them, the update returns 400, so this endpoint is not a way to change that Bundle's Plugins.

**Does the update add a Plugin, or only keep existing ones?**
The two cases follow different rules. For an addition, meaning a Plugin that the Bundle does not currently hold, the Plugin must be available to the organization, and this applies to each Plugin the update adds. Keeping is always permitted: when the Bundle already holds a Plugin, the update can retain it. The availability requirement is thus a condition on new entries only, and the Plugins already in the Bundle do not have to satisfy it in order to stay.

**Could another update reach the same Bundle?**
When two updates are made to one Bundle's Plugins, the later one wins. Since each update is a replacement, the list that stands after two replacements is the one from the later request. A person or script whose update came first should expect that result to give way to the update that follows it.